**Claude Tag requests and the `actor` object in Inference hooks**

Claude Tag is one origin of Inference hooks requests in which `actor.id`, the user's identifier, is often null. Whenever `actor.id` is null, `actor.groups` is null or absent as well. The same outcome occurs when Anthropic can't look up the user's groups. An AI security server in a Claude Enterprise organization, the only kind of organization with Inference hooks, should interpret this as unknown membership with its own default policy and never as an empty list.